A new agent in the anthropics/financial-services repository (Anthropic's Claude for Financial Services) needs two directories that share the same `<slug>`. The first is the agent plugin, which holds `agents/<slug>.md` and a `skills/` folder. The second is a matching cookbook directory for Managed Agent deployment.

```
plugins/agent-plugins/<slug>/
  agents/<slug>.md
  skills/
managed-agent-cookbooks/<slug>/
```